**Qdrant Skills plugin: are Rust and .NET covered, or only Python?**

Rust and .NET are both covered. Qdrant Skills, the plugin from Qdrant in the Claude plugin marketplace, provides agent skills for Qdrant vector search, and its listing says that the SDK usage part spans six languages and platforms: Python, TypeScript, Rust, Go, .NET and Java. Python comes first in that list, but it is one entry among the six. SDK usage sits alongside the plugin's other topics, which include scaling, performance optimization, search quality, monitoring, deployment, model migration and version upgrades.